By December 17, 2024, batch processing for Claude stood at a different stage on each platform. Google Cloud's Vertex AI offered batch predictions in preview, Amazon Bedrock customers could run batch inference, and the Anthropic API had moved from public beta to general availability. Anthropic reported all three in an update to its October 8, 2024 announcement of the Message Batches API.